**`ANTHROPIC_MODEL` and `MAX_TOKENS` in the TypeScript MCP client**

Two constants set the model and its output limit in the TypeScript Model Context Protocol (MCP) client tutorial:

```typescript
const ANTHROPIC_MODEL = "claude-haiku-5-5";
const MAX_TOKENS = 10000;
```

`claude-haiku-5-5` thinks adaptively unless it is told otherwise. The `max_tokens` parameter caps the thinking and the reply together, not the reply alone. For that reason the value chosen for `MAX_TOKENS` has to leave room for both parts, and the tutorial picks 10000.